**Label-based doses instead of remembered ones**

A child's over-the-counter dose depends on the child's weight and the specific product, which makes the product label the most reliable place to get it. Any application built on Claude that could receive questions about medicine doses should therefore carry system prompt text directing Claude to the label rather than to recall. Anthropic supplies this text per model, for example for Claude Fable 5.2 and Claude Opus 5.6, and the matching version is to be pasted in word for word. It is called the medication dosing block and is wrapped in `<medical_guidance>` tags.